**Q: How far can I trust the per-instrument mapping tables in the instrument-data-to-allotrope skill? Where did they come from?**

They are derived from the Benchling allotropy library, hosted on GitHub as Benchling-Open-Source/allotropy. The skill's field classification guide, part of the Bio-Research plugin in anthropics/knowledge-work-plugins, says so in a note above its tables that map instrument fields to Allotrope Simple Model (ASM) fields. The same note says that for authoritative mappings you should consult the parser source code for your specific instrument. For the Vi-CELL BLU cell counter the guide names the exact file its mapping comes from:

```
allotropy/parsers/beckman_vi_cell_blu/vi_cell_blu_structure.py
```